# Marketing Claims Review in the Product Counsel Plugin

Anthropic's claude-for-legal GitHub repository contains a plugin named product-legal, also called the Product Counsel plugin. One of its skills, marketing-claims-review, examines marketing copy such as landing pages, emails, ads and taglines. It looks for claims that need substantiation (evidence that backs them up), reframing or cutting. The skill is meant to trigger when someone pastes marketing content or makes a request such as "review this marketing copy", "check these claims", "can we say this" or "is this puffery or a problem".

The skill starts from a tension between two teams. Marketing wants to say the product is the best, while legal needs the statement to be true, or at least not provably false. The skill's stated purpose is to locate the claims that will bring a demand letter from a competitor or an inquiry from a regulator, and to suggest how to fix that exposure while keeping the energy of the copy.

Its method works one claim at a time. Claude is instructed to extract every claim and classify it as puffery, factual, comparative, implied or absolute. Each claim that is not puffery gets a substantiation check and a suggested fix. The output goes claim by claim with a call on each, and includes a suggested revision when the copy is short enough.

Confirming that some evidence exists on file does not complete the check. The skill directs Claude to work out what the particular claim requires: who measured it, when, with what sample size, and on what apples-to-apples basis. Implied claims and comparative claims are flagged for heightened scrutiny. Claude is also told to verify that the standards are current, since the skill notes that endorsement and review guides have been updated recently and continue to evolve.